Drawing an architecture diagram for a genealogy site's record summarizer, a developer gets stuck on one box. The service has a name issued by Idira (formerly CyberArk), but where the name comes from and how it travels to the Claude API are unclear.

Idira Secure Workload Access (SWA) handles both parts. Inside an SWA trust domain, a node group assigns the workload its SPIFFE ID. SWA then issues a JWT-SVID, short for SPIFFE Verifiable Identity Document. This is a short-lived JSON Web Token (JWT) with the SPIFFE ID inside it.

The diagram therefore has three links: the node group supplies the ID, the JWT-SVID carries it, and Claude Workload Identity Federation accepts the JWT-SVID in exchange for an Anthropic access token. A trust domain with such a node group has to exist before the Claude side is configured.